Jun wants to save the script that Claude drafted and then revised during a teammate's conversation. He needs the document exactly as it stood at a particular message, and he has two similar-looking identifiers to choose from.

In the Claude Compliance API, the Get chat messages response (`GET /v1/compliance/apps/chats/{claude_chat_id}/messages`) gives each message an `artifacts` list, which may be null. Artifacts are versioned documents the assistant generated or updated in that message. Each entry has an `id` such as `claude_artifact_abc123`, an `artifact_type` such as `application/vnd.ant.code`, a `title`, and a `version_id` such as `claude_artifact_version_abc123`. The type and title can be null.

The download endpoint, `GET /v1/compliance/apps/artifacts/{artifact_version_id}/content`, takes the version ID, so Jun uses `version_id` rather than `id`:

```
GET /v1/compliance/apps/artifacts/claude_artifact_version_abc123/content
```